Miriam, a backend developer at an events company, expects that letting one model ask another for help means writing a relay: detect the request, package the conversation, make a second call, and feed the answer back.

The advisor tool, which Anthropic released in beta on the Claude Platform on April 9, 2026, removes that work. It is a server-side tool that, Anthropic says, Sonnet and Haiku know to invoke when they need guidance; the launch evaluations used Sonnet 4.6 and Haiku 4.5. The executor, meaning the model running the task, decides when to invoke it.

When that happens, Anthropic routes the curated context to the advisor model and returns the plan, and the executor continues. The whole handoff stays inside a single `/v1/messages` request, with no extra round-trips or context management. Miriam declares `advisor_20260301` in her Messages API request and writes no relay.